**`matches no known tool — check for typos` in non-interactive Claude Code**

This is the longer form of the Claude Code warning about a deny or ask permission rule with an unrecognized tool name. Claude Code prints it on stderr in non-interactive mode (a `-p` run) when the output is text:

```text
Permission deny rule "Bsh" matches no known tool — check for typos.
```

Other permission rule warnings, such as "is not matched by file permission checks", also appear on stderr in full in that mode. With `--output-format json` or `stream-json`, they go to the debug log instead.